**Q: I like to comment generously and add a usage section to the README for each new feature. That's welcome in anthropic-sdk-typescript, isn't it?**

No on both counts. The repository's `CLAUDE.md` contributor guide says to write no comment by default. A comment that is needed stays at a line or two and states a non-obvious why. It never restates the code, narrates its history, records tracked work or notes what another SDK does.

Public API is different: it gets a doc comment, and when behavior changes you update that comment along with any Markdown guide covering the feature.

`README.md` takes no added documentation. Its only documentation link is the one to the docs site, which is where documentation goes.